`managed-agents-2026-04-01` is the beta header required for event deltas in Claude Managed Agents, the feature that streams an agent's response text as a live preview while the model is still generating it. Beta headers give access to experimental features and new model capabilities before they become part of the standard API. Event deltas are in beta on every model, so the header is needed whichever supported model the agent uses.